The ELA (English language arts) reference of Anthropic's `k12-lesson-differentiation` skill lists five failure modes to avoid when scaffolding for below-level students. They are substituting an easier text, passage or writing prompt; reducing the writing purpose, such as argument to summary or multi-paragraph to single sentence, when the standard requires the original form; pre-filled graphic organizers that leave only a blank for the final answer; telling students what the text is about before they read; and sentence starters that answer the task.